A client that watches only the primary thread of a Claude Managed Agents multiagent session (beta) will miss one kind of subagent activity: tool calls the server refused by its own decision. To see such a call and the error tool result it produced, the client has to read that subagent's thread stream, because neither is cross-posted to the primary thread. The subagent is not stopped by the refusal. This is how server denials behave under the `auto` permission policy.